`web_fetch_20260209` is one version of the web fetch tool in Claude Platform's beta Messages API (POST `/v1/messages`). Besides `type` and `name: "web_fetch"`, its definition takes ten optional fields: `allowed_callers`, `allowed_domains`, `blocked_domains`, `cache_control`, `citations`, `defer_loading`, `max_content_tokens`, `max_uses`, `strict` and `url_sources`. Neither `use_cache` nor `response_inclusion` is part of this version.

```json
{
  "type": "web_fetch_20260209",
  "name": "web_fetch",
  "max_uses": 5,
  "max_content_tokens": 10000
}
```